A sports-news site generates match recaps with Claude Opus 5. Wanting quick copy, the developer turned reasoning off while leaving effort at its top level, and every request came back with a 400.

The pairing is the cause. On Claude Opus 5, `thinking: {type: "disabled"}` is available only at effort `high` or lower. Combining it with `xhigh` or `max` returns a 400. The fix is either to drop effort to `high` or below, or to keep `max` and leave thinking on.

Deleting the `thinking` field doesn't turn reasoning off. Thinking is on by default on Claude Opus 5: omitting `thinking` runs adaptive thinking, and sending `{type: "adaptive"}` is equivalent. If the editors hoped to read the model's full reasoning behind a recap, that isn't possible either, because Claude Opus 5 never returns raw thinking tokens.